**Long agent loop on the Claude API, tool results keep stacking up. What trims them?**

Server-side, you have context editing, which clears content from the context, and compaction, which condenses it. You can also prune on the client at natural boundaries in the work, but gate that option on models that run the preserved-thinking check: on those models, editing earlier turns client-side invalidates later thinking.

Neither route pays off everywhere. Skip them if your loops are short, or if the material you'd clear is still needed later in the run. Factor in caching as well, since each edit breaks the prompt cache from the edited point onward. Apply the change as its own diff and compare pass rate and cost per task with your previous configuration.